All meeting video in the Custom UI mode of the Zoom Meeting SDK for Windows ends up composited onto a single surface. That surface belongs to a child window sitting inside the app's parent window: a D3D11 swap chain is bound to the child, and its window procedure (WndProc) is owned by the SDK. Apps have no direct view of, or control over, this child HWND. It is created internally by `CreateVideoContainer(hParentWnd, rc)`.